**When a verified token still doesn't fit the rule**

A capital letter where the federation rule has lowercase, or a missing `*` at the end of a pattern meant to cover many subjects, can cause a denial in Claude Platform's Workload Identity Federation even though the JWT's signature is fine. Subject comparison is case-sensitive and exact unless a trailing `*` turns it into a prefix match. Extra conditions are checked key by key against same-named claims at the JWT's top level. Review `subject_prefix` against `sub`, then each entry of the rule's `claims` map.